**Do the system prompts change when latency pressure is on?**

They stay identical. The Claude Cookbook's Python notebook "Multi-agent teams under latency pressure and budgets" defines two system prompts, `LEAD_SYSTEM` for the lead agent and `HELPER_SYSTEM` for the helpers it spawns. They describe roles, delegation and answer format, and neither mentions time.

With `latency_pressure=True`, the single prompt change is one sentence named `TIME_MATTERS`: "Time matters here: do not spend time that can be avoided, and the earlier a correct result is obtained, the better." It goes at the end of the lead's task and of each helper's brief, which are user messages. The pressure arm also appends an elapsed-time line such as `[elapsed 252s]` before each API call, but in prompt wording the sentence is the only difference from the stock run.